Tool use in the Claude API splits the work between deciding on a call and running it. Claude makes the decision, weighing the user's request against the tool's description. It then returns a structured call. For client tools, the developer's application runs that call. For server tools, Anthropic runs it.